# Troubleshooting: a Claude API agent loop runs only one of several requested tools

**Symptom.** A Python agentic loop (the `while` loop that runs tools and returns results until `stop_reason` is no longer `"tool_use"`) executes one tool, although the response asked for more.

**Cause.** When Claude has several tool calls that don't depend on each other, it might put multiple `tool_use` blocks in one response. These are parallel tool calls. A line like the following selects the first block and ignores the rest:

```python
tool_use = next(block for block in response.content if block.type == "tool_use")
```

That line belongs in a loop whose every `client.messages.create` call includes `tool_choice={"type": "auto", "disable_parallel_tool_use": True}`. Check whether your requests carry it. A loop built for parallel calls omits that `tool_choice` value and has to visit every `tool_use` block in `response.content`.

**Fix.** Gather one `tool_result` block for each call, then return the whole batch in a single user message. With the Anthropic Python SDK, where `run_tool` is your function that executes a tool and returns a dict:

```python
while response.stop_reason == "tool_use":
    tool_results = []
    for block in response.content:
        if block.type == "tool_use":
            result = run_tool(block.name, block.input)
            tool_results.append(
                {
                    "type": "tool_result",
                    "tool_use_id": block.id,
                    "content": json.dumps(result),
                }
            )

    messages.append({"role": "assistant", "content": response.content})
    messages.append({"role": "user", "content": tool_results})

    response = client.messages.create(
        model="claude-opus-5-6",
        max_tokens=1024,
        tools=tools,
        messages=messages,
    )
```

**Check.** If a response held two `tool_use` blocks, the user message after it should hold two `tool_result` blocks side by side. The two `messages.append` calls sit outside the `for` statement so that the results travel together.